Queuing a follow-up while Claude is still responding in Cowork stopped requiring a dedicated Queue button on 2026-07-14. With Claude Desktop v1.21459.0, you type the message, and sending it mid-response places it in the queue. The control that does this is the composer's standard Send button, which shows up once you start typing.